**Q: Background agents can't ask for permission, right? I remember their prompts just being auto-denied in the TypeScript Agent SDK.**

That was the behavior before version 0.3.186. That release of the Claude Agent SDK for TypeScript changed background agents to forward their permission prompts to the `canUseTool` callback instead of auto-denying them, so your app gets to make the decision.

Two related changes shipped with it. The `can_use_tool` control request gained an `agent_id` field, which identifies the agent behind a permission request. Stdin also began staying open while background tasks are running. If your code was written on the assumption that background agents never reach `canUseTool`, update it to expect their prompts on 0.3.186 and later.